A buyer universe, the set of potential acquirers in a sell-side process, has to be built around some target, and Anthropic's Investment Banking plugin (GitHub repository anthropics/financial-services) gives Claude two ways to learn it. The user can name a company or sector as the command's argument, or leave it out and have Claude ask about the target company. This rule belongs to the `/buyer-list` command, whose argument hint is "[company or sector]" and whose file states:

```
If a company or sector is provided, use it. Otherwise ask the user for the target company details.
```